**Fitting a templated legal reply to the requester's jurisdiction**

Regulations, timelines, rights information and terminology are the four parts of a templated legal response that are adjusted for jurisdiction. The cited regulations are checked against the requester's jurisdiction, the timelines are changed to match the law that applies, rights information specific to the jurisdiction is added, and the legal terms used are ones appropriate to it. Claude receives these instructions in Step 5, Generate Response, of the `/legal-response` skill in Anthropic's Legal Productivity Plugin.